Getting figures out of the financial model and valuation and into Python comes before plotting. Product and geography revenue can be pulled from the Task 2 Excel model or typed in by hand, discounted cash flow (DCF) sensitivity values come from the Task 3 valuation, and three margin series cover gross, EBITDA and free cash flow (FCF) margins. The values below are sample figures for illustration only:

```python
gross_margin = [58.0, 59.2, 60.5, 61.8, 63.0, 64.5, 66.0, 67.0, 67.5, 68.0]
ebitda_margin = [12.0, 15.5, 18.8, 22.0, 25.0, 28.0, 30.5, 32.0, 33.0, 34.0]
fcf_margin = [8.0, 11.0, 14.5, 18.0, 21.0, 24.0, 26.5, 28.0, 29.0, 30.0]
```

This extraction is Step 2 of Task 4 in the initiating-coverage skill of `anthropics/financial-services`.